go-spiffe v2 supplies the SPIFFE Workload API client that lets a Go workload pass JWT-SVIDs (signed workload tokens) directly to the Anthropic Go SDK for Claude API access. Open a source with `workloadapi.NewJWTSource`, defer its `Close`, and wrap `FetchJWTSVID` in a `func(ctx context.Context) (string, error)` that returns `svid.Marshal()`. That function goes to `option.WithFederationTokenProvider`.

```go
const audience = "https://api.anthropic.com"

ctx := context.Background()
source, err := workloadapi.NewJWTSource(ctx)
if err != nil {
	panic(err)
}
defer source.Close()

fetchJWTSVID := func(ctx context.Context) (string, error) {
	svid, err := source.FetchJWTSVID(ctx, jwtsvid.Params{Audience: audience})
	if err != nil {
		return "", err
	}
	return svid.Marshal(), nil
}

client := anthropic.NewClient(
	option.WithFederationTokenProvider(fetchJWTSVID, option.FederationOptions{
		FederationRuleID: os.Getenv("ANTHROPIC_FEDERATION_RULE_ID"),
		OrganizationID:   os.Getenv("ANTHROPIC_ORGANIZATION_ID"),
		ServiceAccountID: os.Getenv("ANTHROPIC_SERVICE_ACCOUNT_ID"),
		WorkspaceID:      os.Getenv("ANTHROPIC_WORKSPACE_ID"),
	}),
)
```